**Design note: an admin form for Claude Tag channel settings**

*Goal.* An internal tool lets administrators edit the settings of Slack channels set up for Claude Tag. It saves through the Claude API's beta Update Slack Channel endpoint, `POST /v1/organizations/claude_tag/slack_channels/{id}`.

*What the form displays.* The `settings` object in the endpoint's example response has six entries: `enabled`, `environment_id`, `guest_policy`, `instructions`, `model` and `reply_mode`. The values of `guest_policy` and `reply_mode` are objects, for instance `{"type": "allow"}` and `{"type": "automatic"}`, so the display code reads their `type` field.

*Three states per control.* Updates are partial, so each control tracks whether it is untouched, edited or reset. An untouched control is omitted from the request, which leaves the setting unchanged. An edited control sends its value. A reset control sends null, which clears the setting so that the channel inherits it.

*One save result.* The form never reports a partial success. If the endpoint refuses a single value, nothing from that request is stored, so the form keeps all pending edits on screen.

*Parsing `sources`.* The response's `sources` object uses the same six keys as `settings`. In the example, each entry looks like `{"slack_channel_id": "slack_channel_id", "type": "slack_channel"}`. The parser special-cases `sources.instructions`, which is an array of these objects.

*Group direct messages.* The form is disabled for them. They take no settings, and the endpoint answers an update to one with HTTP 400.